**Two forms of the Docker Compose `setup` service command**

The `setup` command reruns setup on a Claude Enterprise MCP tunnel during a domain or ID correction, right after the stored domain is removed. Without a setup token for the correct tunnel, run only:

```bash
docker compose run --rm -T setup
```

With a token, run this from the deployment directory and paste the token at the prompt. It reaches setup through the `API_TOKEN` environment variable, and the log ends with `init completed successfully`.

```bash
(
  printf 'Setup token: '; read -rs API_TOKEN; echo
  export API_TOKEN
  docker compose run --rm -T -e API_TOKEN setup </dev/null
)
```